A company running Claude on all three of Amazon Bedrock, Vertex AI and Microsoft Foundry has three different things to connect before it tags requests by end customer. For Bedrock it is the AWS account, and for Vertex AI the Google Cloud project. For Foundry it is the organization that holds the Foundry resource, and only deployments hosted on Anthropic qualify. Each one gets linked to the organization where the customers were registered as user profiles. Until a platform's link exists, no user profile ID (the `uprof_` value) should be sent from it.